**Decision guide: matching a network to BlockchainQuery's tools**

BlockchainQuery is a Claude marketplace plugin for blockchain lookups. Choosing among its tools starts with identifying which of its six supported protocols a network belongs to.

**If the network is Ethereum, Arbitrum, Base, Polygon or Optimism,** it is in the EVM (Ethereum Virtual Machine) group, which includes 35+ more networks besides these five. Nine listed tools carry the EVM prefix. Six of them follow a `get` pattern: `evm_get_balance`, `evm_get_block`, `evm_get_transaction`, `evm_get_receipt`, `evm_get_logs` and `evm_get_token_info`. The remaining three are `evm_call`, `evm_call_contract` and `evm_estimate_gas`.

**If the network is Osmosis, Pocket or Akash,** it belongs to Cosmos, a group with 10+ more networks. The relevant tool names begin with `cosmos_`.

**If the question concerns Solana or Sui,** each is a supported protocol with its own prefix, `solana_` or `sui_`.

**If it concerns Near or Tron,** both are named as supported protocols, but the tools shown in the marketplace listing include none with a Near or Tron prefix.

**If the question is about the chains in general,** two listed tools have no protocol prefix at all: `list_chains` and `get_chain_info`. They are the only listed tools that are not tied to a single protocol.